**Can I delete the `Thinking` field altogether?**

*C# dev, migrating off a manual thinking budget. Is it simpler to remove the property than to change it?*

Sometimes, depending on the model. The standard move from extended thinking (a budget that you set) to adaptive thinking (Claude decides how much to reason) is to set `thinking` to `{type: "adaptive"}` and send no `budget_tokens`. In the C# and Go SDKs, those names are `Thinking` and `BudgetTokens`.

Omitting the field works instead on models where thinking is always on or on by default. Claude 5 and later models and Claude Mythos Preview think when the parameter is missing. On other models, such as Claude Opus 4.6, leaving it out means thinking is off, so there you need the explicit `{type: "adaptive"}` value.